`api/agent_config.py` holds the two agent configs of the ACME Travel example in anthropics/commerce-agents. The shopping config asks for `travel_date` on dated searches and sets a `domain_rules` line on naming places. The merchant config adds `nightly_rate` to two lists, `price_bearing_fields` and `listing_update_blocked_fields`.